One failure is loud and the other is silent, but both trace to the same default in self-hosted Claude Managed Agents releases after 0.14.0. The loud one: sessions won't start for an agent that names a web tool and keeps it on. The silent one: the remaining agents go without those tools and raise no error. Avoid both by turning on web tools if your agents use `web_search` or `web_fetch`.